**What's the quickest way to log the request ID and workspace for a streamed call in the Anthropic Ruby SDK? I'd prefer not to dig through headers.**

`MessageStream`, the object returned by `client.messages.stream`, has a dedicated method for each. `request_id` returns the `request-id` response header of the streaming request, and `workspace_id` returns the `anthropic-workspace-id` response header. Each method returns `nil` if its header is absent, so your logging code should allow for that. Here `anthropic` is the client:

```ruby
stream = anthropic.messages.stream(
  max_tokens: 1024,
  messages: [{role: :user, content: "Say hello there!"}],
  model: :"claude-sonnet-5-6"
)

puts(stream.request_id || "no request-id header")
puts(stream.workspace_id || "no anthropic-workspace-id header")
```

For any other response header, use `stream.headers`.